**Zoom RTMS transcript parameters**

The transcript parameters of Zoom RTMS are `content_type`, `src_language` and `enable_lid`. A `content_type` of 5 means TEXT, and a `src_language` of 9 means English. Setting `enable_lid` to `false` fixes the language so that it does not switch automatically. The manual WebSocket example in the partner-built Zoom plugin (anthropics/knowledge-work-plugins), which implements the RTMS protocol without the SDK, shows this block:

```javascript
{
  content_type: 5,     // 5=TEXT
  src_language: 9,     // 9=English
  enable_lid: false    // Fixed language, no auto-switch
}
```